After each Claude Code session, front-end developer Ingrid runs her linter by hand over whatever Claude touched, and sometimes she forgets. She wants the fix-up to happen automatically and to ship with her team's plugin.

A hook in a Claude Code plugin does this. A hook runs when an event it matches fires, and plugin hooks live in `hooks/hooks.json` under the plugin root. Ingrid writes `my-plugin/hooks/hooks.json`:

```json
{
  "hooks": {
    "PostToolUse": [
      {
        "matcher": "Write|Edit",
        "hooks": [{ "type": "command", "command": "f=$(jq -r '.tool_input.file_path') && npm run lint:fix -- \"$f\"" }]
      }
    ]
  }
}
```

The event is `PostToolUse`, and the `Write|Edit` matcher covers each file Claude writes or edits. The command extracts `.tool_input.file_path` with `jq` and passes that path to `npm run lint:fix`. To trigger it, she loads the plugin and asks Claude to edit a file.